**Got a working Python snippet for calling PubMed through the Messages API?**

Here is one for the Anthropic Python SDK, using the MCP connector (beta) with an Anthropic API key:

```python
import anthropic

client = anthropic.Anthropic()

response = client.beta.messages.create(
    model="claude-sonnet-5-5",
    max_tokens=4096,
    messages=[{"role": "user", "content": "Find recent papers on CRISPR gene editing in cancer treatment"}],
    mcp_servers=[{"type": "url", "url": "https://pubmed.mcp.claude.com/mcp", "name": "pubmed"}],
    tools=[{"type": "mcp_toolset", "mcp_server_name": "pubmed"}],
    betas=["mcp-client-2025-11-20"]
)
```

The call goes through `client.beta.messages.create`. The `mcp_servers` entry gives the PubMed MCP server's URL and names it `pubmed`, the `mcp_toolset` entry in `tools` refers to the server by that name, and `betas` supplies the required beta value `mcp-client-2025-11-20`.